Requests that differed slightly from the expected task defeated the early AI features in Descript's video editor. Targeting just a few paragraphs, or putting edits in a new composition instead of changing the original, fell outside the rigid orchestration. Descript's Head of AI Engineering, Rachel Bloch Mellon, said of such requests that an open prompt box did not solve the problem: "it just wasn't going to work." The limit came from hard-coded pipelines like "Edit for clarity", which split a script into chunks, passed it to an LLM and applied cuts in a batch.